Chidi builds dashboards for an engineering department. His manager wants usage of the team's coding tool broken down by terminal, language and operating system, plus a figure for active time. He needs to know which versions report which data.

Claude Code's OpenTelemetry (OTEL) logging grew over three releases:

- 1.0.28 added the attributes `terminal.type` and `language`.
- 1.0.39 added an Active Time metric.
- 1.0.51 made the OTEL resource include `os.type`, `os.version`, `host.arch` and `wsl.version`.

One of these carries a condition: `wsl.version` is included only if Claude Code is running on Windows Subsystem for Linux. Chidi should expect that field to be absent for other machines. Of the three releases, 1.0.51 is the first to have everything on his manager's list.